Getting the LaunchDarkly SDK into a codebase involves installing the dependency or a dual-SDK pair, configuring env and secrets with consent, adding init at the entrypoint(s), and checking that everything compiles. In the LaunchDarkly plugin for Claude, those four onboarding actions are performed by a skill that sits under `sdk-install` and is followed by `run`. Its name is `apply`.